**Besides the Claude API itself, where can I set effort on a Managed Agents agent? We haven't chosen a cloud yet.**

Three other platforms list the effort parameter as available in Managed Agents: Amazon Bedrock, Claude Platform on AWS, and Claude Models on Google Cloud (Anthropic managed). There you control how many tokens Claude spends by setting `effort` on the agent's model object or in a session's model override.

Four platforms list effort for the Messages API only: Amazon Bedrock (bedrock-runtime), Claude Models on Google Cloud (Google managed), Microsoft Foundry (hosted on Anthropic) and Microsoft Foundry (hosted on Azure). The names are close, so the variant matters on both Bedrock and Google Cloud. Supported models also vary by platform; Claude Platform on AWS, for example, lists no Claude Mythos model.